Matching books to bank activity each month is called reconciliation, and it is a task where accuracy matters. By Anthropic's count, published December 8, 2026, customers had finished this task over 120,000 times. They did so using QuickBooks in Claude, which Anthropic developed in partnership with Intuit.